Nadia builds back-office software for a furniture wholesaler. Her application can already host a web browser, and she wants an AI agent to look at supplier websites in that browser and operate them. She has an Anthropic API account and needs to know which tool fits.

The answer is the browser use tool, whose identifier is `browser_toolset_20260801`. It is a client toolset for API accounts, and it lets an agent both read and act in a browser that the developer's application hosts. Nadia's application supplies the browser, because Anthropic doesn't run the browser actions.

Reading covers a page's accessibility tree, elements, forms and tabs. Acting includes screenshot-and-click control, form input and tab management. For Nadia, this means hosting the browser in her own application and giving her agent `browser_toolset_20260801` to work inside that browser's viewport.